The speed-to-lead skill in Anthropic's Small Business plugin gives Claude two paths, in order, for building lead criteria when there is no CRM and no accounting connector. First, ask the owner for a couple of lines: what they take on, who for, how far they travel, and what is too small to be worth it. Second, if the owner would rather not answer, draft criteria from the inquiries themselves and confirm the draft once. The skill states that "Zero connectors is a supported path, not a degraded one."